**Q: I need to generate a PDF report in Python with a title and a table. What's the basic skeleton in reportlab?**

Use the classes in `reportlab.platypus`. The advanced reference (REFERENCE.md) of the pdf skill in Anthropic's anthropics/skills repository follows four steps: create a `SimpleDocTemplate` with the output filename, start an empty `elements` list, append content to it, and call `doc.build(elements)`. The title is a `Paragraph` styled with `styles['Title']`, where `styles` comes from `getSampleStyleSheet()` in `reportlab.lib.styles`. The table is a `Table` built from a list of rows. `TableStyle` is imported from the same module for formatting the table. A trimmed version with the reference's sample data:

```python
from reportlab.platypus import SimpleDocTemplate, Table, TableStyle, Paragraph
from reportlab.lib.styles import getSampleStyleSheet

data = [
    ['Product', 'Q1', 'Q2', 'Q3', 'Q4'],
    ['Widgets', '120', '135', '142', '158'],
    ['Gadgets', '85', '92', '98', '105']
]

doc = SimpleDocTemplate("report.pdf")
elements = []

styles = getSampleStyleSheet()
title = Paragraph("Quarterly Sales Report", styles['Title'])
elements.append(title)

table = Table(data)
elements.append(table)

doc.build(elements)
```